**Q: Do the helper processes Claude Code launches inherit my API key or other secrets through their environment?**

Claude Code 2.1.325 (November 13, 2026) removed certain secrets from two groups of programs. First, the programs that Claude Code's sandbox starts for its own use, its network bridge being one example, were changed to run without Claude Code's sign-in tokens and API keys in their environment. Second, ripgrep, local git commands and the sandbox runtime's own helper programs were changed to run without the passphrase for the mTLS (mutual TLS) client key in their environment. The pairing matters: tokens and API keys were withheld from the first group, and the mTLS passphrase from the second.